# Decision guide: can I override this Claude Code setting myself?

The answer depends on who set the value: your team, through a committed file, or your organization, through managed settings.

**Start with `/status`.** Run it in Claude Code and read the `Setting sources` line. If your organization manages Claude Code, that line names the managed source that applies to you.

**If the value comes from the committed `.claude/settings.json`, yes.** Save your own value in `.claude/settings.local.json` inside the project. Claude Code applies the local file over the committed one, and no commit is needed. When the team file has `"model": "claude-sonnet-5"`, this local file switches only your sessions:

```json
{
  "model": "claude-opus-5-5"
}
```

**If your organization has decided the setting, your files won't change it.** Some settings are fixed for you under management, whatever you put in your own settings files. The policy usually reached you in one of these ways:

- **From a server:** server-managed settings that Claude Code fetches from the claude.ai admin console or a self-hosted Claude apps gateway.
- **From the device:** an MDM or OS-level policy, or a `managed-settings.json` file in a system directory.
- **From a host application:** an embedding host such as Claude Desktop, using the SDK `managedSettings` option.

**If you are in Cowork, narrow the list.** For a Cowork session running on your machine in the Claude Desktop app, server-managed settings from the claude.ai admin console are not fetched. Policy deployed to your device is still read, unless `requireCoworkFullVmSandbox` is set in your organization's Claude Desktop configuration.